Granting or refusing permission in Claude Managed Agents requires two pieces of information: which call is meant, and what the verdict is. The call is named by the ID of the stream event that announced it, `event.id` (typically `sevt_...`), and a `toolu_...` ID must not be used in its place. The verdict is one of two strings, `'allow'` or `'deny'`. This applies to `agent.tool_use`, `agent.mcp_tool_use` and `agent.custom_tool_use` events whenever `evaluated_permission` equals `'ask'`. Both pieces travel in a `user.tool_confirmation` event, built here in TypeScript:

```ts
const reply = {
  type: 'user.tool_confirmation',
  tool_use_id: event.id, // sevt_...
  result: 'deny',
}
```